**Q: Am I right that in Zoom Phone, kicking one person out of a monitoring group and clearing out everyone use the same OAuth scope?**

Yes. The granular OAuth scopes reference in the Zoom plugin for Claude (anthropics/knowledge-work-plugins) lists `phone:delete:monitoring_group_member:admin`, along with its counterpart `phone:delete:monitoring_group_member:master`, against two Zoom Phone endpoints. One is "Remove a member from a monitoring group", which handles a single member. The other is "Remove all monitors or monitored members from a monitoring group".

No separate scope is listed for the bulk removal. Deleting the group itself is a different matter and is paired with `phone:delete:monitoring_group:admin` or `phone:delete:monitoring_group:master`, whose resource name lacks the `_member` ending.